**`system` as a list of cached text blocks in the Claude Messages API**

`system` accepts a list of text blocks, and prompt caching can put a `cache_control` breakpoint on each block. Using two blocks caches the instructions and the RAG (retrieved) documents separately. In the Python SDK:

```python
system=[
    {"type": "text", "text": instructions, "cache_control": {"type": "ephemeral"}},
    {"type": "text", "text": documents, "cache_control": {"type": "ephemeral"}},
]
```

The static instructions, which rarely change between requests, take the first position. Updating `documents` therefore leaves the tools cache and the instructions cache intact. On models with preserved thinking, a mid-conversation update belongs in a new message, since editing earlier content can return a 400 error when thinking blocks are sent back.